**Round trip: what each model reads**

A round trip runs a conversation on Claude Fable 5.1, then on an older model such as Claude Opus 5, then on Claude Fable 5.1 again. Provided the client keeps the history intact, the result observed through four turns on the Claude API was:

| Reader | Claude Fable 5.1 blocks | Older model's own block |
|---|---|---|
| Claude Fable 5.1 | read, from before and after the switch | read |
| Older model | dropped | kept |

No `thinking` block is lost once Claude Fable 5.1 is back.